The submission portal for the Claude directory shows a plugin's supported surfaces, out of chat, Cowork, and Claude Code, before the author submits it. One component has a specific listing rule: a mod, which is code that a plugin names under `modules` in `hooks/hooks.json`, is listed in the directory for Claude Code.